**Changing effort mid-conversation to restore search on Claude Fable 5.1**

A mid-conversation effort change raises or lowers the effort level for particular turns instead of for an entire conversation. It is useful with search tools because Claude Fable 5.1 at `low` effort calls a search or retrieval tool less readily than Claude Fable 5 does, and answers from memory more readily. In some cases the simplest fix is to raise effort on just the turns where this happens. In other cases a system prompt nudge toward verification helps instead.